Sixty seconds of waiting followed by a single retry of the affected candidate is the response to the first `RATE_LIMIT_EXCEEDED` that Canva returns in a session. A `JOB_FAILED` error also earns one retry, but only after `job.error.message` has been read and the field values or asset IDs corrected. Success requires two things from `GET /autofills/{job_id}`: `status == "success"` and a present `result.design.id`. These checks form the "Verify job status" step of the canva-creator skill in Anthropic's small-business plugin.